**Glossary: how a linked customer gets billed**

These terms belong to Linked billing in Claude Platform OAuth, a Beta Service whose endpoints, parameters and behavior can change.

**Customer access token.** An OAuth token that can bill one customer only. A request that carries it and names another of your user profiles is rejected with `400 invalid_request_error`.

**Operator service account.** Your own credential. It manages user profiles and sends the requests that you pay for, and it keeps both abilities whichever way the setting described below is switched.

**Operator-only authentication.** The default arrangement, in which the operator service account bills any linked customer without holding that customer's access token. The request names the customer's user profile and sets this in `billing_policy`:

```
bill_to: "user_profile"
```

An expired customer access token has no effect on this path.

**`disable_operator_only_auth`.** The API name of the setting that ends operator-only authentication. The Claude Console labels it **Disable operator-only tokenless authentication**. It is meant for the point at which every customer's requests use their own access token. With it on, nothing except a customer's own token can bill them, which rules out a bug that charges the wrong customer by naming the wrong user profile. The cost is that all customer requests then rely on token refreshes. Turning the setting off again brings back the default.

**Refresh.** The exchange of a customer's refresh token for a new pair of tokens. An access token lasts at most 1 hour, so the refresh has to happen before it expires.